`~/.claude/data/healthcare/documents/data.sqlite` is the SQLite database of the contracts engine in the anthropics/healthcare plugin. Its directory carries the name of the server, `documents`, and not the name of the skill, `contracts`. The database is shared across checkouts and is safe to delete, which is also what the schema version check tells users to do. Corpus names are stored in `corpus_documents.corpus`, and the contracts `verify` skill says to query that column before assuming what a corpus is called.